Server-to-Server OAuth, abbreviated S2S, is covered by three official repositories among Zoom's REST API samples. Python developers can consult `server-to-server-python-sample`. Generating an S2S token is the job of the utility `server-to-server-oauth-token`. A starter API for S2S OAuth is available as `server-to-server-oauth-starter-api`. All three are hosted under github.com/zoom and named in the curated sample list of the Zoom plugin in Anthropic's knowledge-work-plugins repository.